Creating a key and then pointing a workspace at it are two steps that each affect how a Claude Console organization's data is protected, so the Admin API counts both as sensitive actions, which API keys can't perform by default. Use an access token with the `org:admin` scope. The key is created or changed through `POST /v1/organizations/external_keys` or `POST /v1/organizations/external_keys/{external_key_id}`. The workspace gets its external key through `POST /v1/organizations/workspaces` or `POST /v1/organizations/workspaces/{workspace_id}`, carrying `external_key_id`.